**Postmortem: a project switcher that broke thinking blocks on Claude Fable 5.1**

*What happened.* A coding assistant built on the Claude API let users change the active repository during a chat. On each switch, the harness rebuilt the `system` parameter with the new repository's conventions and resent the conversation to Claude Fable 5.1. Some of those requests failed with `bound to a different conversation`.

*Cause.* Assistant turns from Claude Fable 5.1 can include thinking blocks, which the application sends back with the history. The API runs a prefix check on them: a block passes only while the system prompt, the tool list and every earlier message are unchanged. A rebuilt `system` value sits ahead of every block, so the check failed. The same edit invalidated the prompt cache from the changed point onward.

*Why it went unnoticed.* The team's alert watched only for 400 errors. A prefix check failure might or might not end in a 400, so the alert could not catch every case.

*How it was found.* An engineer captured the exact requests sent over a few ordinary turns and compared each with the one before. Consecutive requests should match up to the appended turns, and these differed in `system`. Running a session with `prefix_mismatch_behavior: "drop_block"` and logging `input_transformations` is the other way to find such edits. That setting needs the `thinking-binding-controls-2026-08-01` beta header.

*Fixes.*

1. A repository switch now sends a mid-conversation system message, and `system` stays fixed for the session. Tool changes follow the same route, leaving `tools` untouched.
2. Each assistant turn is stored as the API returned it, thinking blocks included. New turns go only at the end, and earlier ones are never rewritten.
3. The harness handles both outcomes of a failed check, the 400 error and the case without one.